Landscapers using a garden-design service reply to a paused agent, and some of those replies fail with a 400 error. The developer wants to hide the reply box in such cases, yet neither the pause notification nor the retrieved session says what caused the pause.

In Claude Managed Agents, `stop_reason` lives in the session's events. It is absent from the webhook payload, and the session object has no such field. When the `session.status_idled` webhook arrives, the handler should list the session's events, find the latest `session.status_idle` event, and read its `stop_reason`.

A value of `budget_reached` means the session paused at its budget. Further `user.message` events then return a 400, and only changing or removing the budget resumes the session. Otherwise the agent is awaiting input: a tool approval, a custom tool result, or the next message. With async tools, the webhook might not fire for a call that waits on the application.